An hour ago, a developer shipped a reworded system prompt for a bike repair advice app on `claude-haiku-5-5`. Ongoing chats began failing with the Claude API 400 error that a thinking block "is bound to a different conversation," and she wonders whether rolling back would help.

For a recent change, it can. Preserved thinking checks that the content before each thinking block hasn't changed since Claude produced it. Putting back what the code changed, here the earlier `system` text, makes the thinking from before the change valid again.

The rollback has a side effect: thinking produced since the change now fails. She must either remove those newer blocks or keep sending `thinking.block_binding.prefix_mismatch_behavior` set to `"drop_block"`, which makes the API drop invalid thinking. That setting is beta and needs the header `anthropic-beta: thinking-binding-controls-2026-08-01` on each request.